A 404 from the messages endpoint, together with no entry in the listing, is what the Compliance API gives for a remote (cloud) session that has been deleted. A chat that a user deletes in claude.ai leaves more of a trace. Its content cannot be retrieved, yet the chat itself still shows up in list results, identified as deleted by a populated `deleted_at` value.